A ski resort's app streams snow reports as schema-shaped JSON. Its home-made HTTP client gives up on any error status and closes the connection after eight quiet seconds. Since adopting Claude Opus 5.6, guests sometimes see a blank report.

Both client settings need adjusting for structured outputs and strict tool use, the features that hold responses to a schema. The Claude API can return 429 and 529 errors when it compiles a JSON output schema, so the client should retry those two statuses instead of treating them as final.

The idle timeout is the second problem. When Claude Opus 5.6 streams this kind of response, output arrives in larger pieces, with up to 30 seconds between events. An eight-second limit can cut off a healthy stream. Raising the timeout above 30 seconds lets the resort's client wait through the longest expected gap.